**Q: I'm new to working with agents, and I can't tell the single-player kind from the multiplayer kind. What should I look at?**

Check whose identity the agent works under. Claude Academy's course Building Effective Human-Agent Teams calls identity one key distinction between the two. A multiplayer agent operates as itself, with its own identity and credentials. A single-player agent is an extension of one user, carrying that person's credentials and knowledge. A practical way to ask the question is whether the agent acts under its own name and sign-in or under yours. Identity is not the whole picture, though: the course lists shared memory and shared context as the other two key capabilities of a multiplayer agent.